Exempting people from AI security server inspection in Claude Enterprise Inference hooks involves two places. Deciding who holds a role happens on the roles admin page, labeled **Manage roles**. Deciding which roles are exempt takes identity management permission and happens in a role selector that has no entries by default. With no entries, all governed requests are inspected, except when **Inspect** is **Only selected roles**. You can recognize the selector by its placeholder, **Select roles to exclude**.